Medications, lab results, vitals, allergies, immunizations, conditions and a care plan each have a tool named for them in one Claude marketplace plugin. Those seven tools are `get_medications`, `get_lab_results`, `get_vitals`, `get_allergies`, `get_immunizations`, `get_conditions` and `get_care_plan`. Two more, `get_health_records` and `search_health_data`, bring the total to nine. The plugin that supplies all nine is HealthEx, whose job is to connect Claude to the health records of the person using it.